**Script output limits and pauses for unread output**

Output limits for scripts in Claude Managed Agents with async tools (beta) are cumulative. The limits on a script's output and on the results of its calls count over the script's whole life. Separately, the server can pause scripts while the agent has a lot of unread output, so a script's progress can depend on how much the agent has yet to read.